# Decision guide: next steps after an `/ip-legal:clearance` triage

The `/ip-legal:clearance` skill belongs to the ip-legal (IP Counsel) plugin in Anthropic's claude-for-legal GitHub repository. It runs a first-pass trademark check, called a triage, which is not a clearance opinion. The skill instructs Claude to close every output with concrete next steps, sorted by what the triage turned up.

**Did the knockout check flag anything?** The knockout check looks for bars intrinsic to the mark, such as being generic, descriptive, deceptive or functional. If it finds an issue, there are two paths: reframe the mark, or accept the descriptiveness bar and plan for secondary meaning over time. The mark is routed for attorney review before it is adopted.

**Did the searched databases return similar marks?** Attorney review is then required before anyone adopts, files or markets the mark. The next step is often a full professional search, meant to find everything that the triage missed.

**Is the senior (prior) mark weak, old, in a different class or abandoned?** When similar marks were found and the senior one fits that description, the question is flagged for attorney review. The triage will not make this call.

**Did nothing similar appear, but no database search ran?** A full search is required before adoption, and the output names the databases that need to be searched.

**In every case:** the output recommends a full clearance opinion from registered trademark counsel, scaled to the investment that the mark will carry. A mark headed for a product line and a Super Bowl ad carries more weight than one for a one-off pop-up.